A Claude API response containing the string `"rbac_group_member_deleted"` reports a deleted RBAC Group Member. That fixed string is the value of `type`, the deleted object type, in the `DeletedRBACGroupMember` object, and every such object carries it. The object comes back from Remove RBAC Group Member, `DELETE /v1/organizations/rbac_groups/{rbac_group_id}/members/{user_id}`, which Claude Enterprise organizations call to remove a User from an RBAC Group; no other organizations have access to the RBAC Groups API.